**Q: What date suffix goes on `mcp_toolset`? Every other Anthropic tool type I've used on the Claude API ends in a date.**

None. The MCP connector, a server tool that runs on Anthropic's infrastructure, has the plain `type` `mcp_toolset`, and that string isn't date-versioned. The version travels in the `anthropic-beta` header.

That header is required. Send one value that your platform accepts, from these three:

- `mcp-client-2026-11-21`
- `mcp-client-2026-09-15`
- `mcp-client-2025-11-20`

For example, on a platform that accepts the newest value:

```
anthropic-beta: mcp-client-2026-11-21
```

Most Anthropic-provided tools do carry a `_YYYYMMDD` suffix in `type`, so your expectation is reasonable, but for the MCP connector the `tools` entry keeps the same `type` whichever header you choose.